**How fresh is Anthropic's compliance activity data, and how long does it stick around?**

On the Compliance API Activity Feed, an activity becomes queryable within 1 minute of occurring, and it is retained for 6 years. Both figures apply whether you poll time windows or read incrementally with a cursor. The 1-minute figure matters most for window polling, where the upper bound `created_at.lt` should sit at least that far in the past. Security posture activities can take longer than 1 minute to become queryable. The 6-year retention doesn't reach back before enablement: apart from Access Transparency events, recording starts when the Compliance API is first enabled for your organization.